**Keeping 20 calls in flight for 30 seconds against an MCP tool**

To hold an MCP server's tool under 20 concurrent calls for half a minute from the command line, use the MCP Inspector CLI. The method must be `tools/call`, the tool is named with `--tool-name`, and `--load` turns the single call into a load test. The limit on calls in flight goes in `--load-concurrency`, and the seconds go in `--load-duration`:

```bash
mcp-inspector --cli <server> --method tools/call --tool-name search \
  --tool-arg query=mcp --load --load-concurrency 20 --load-duration 30
```